**The `[` character in Claude Code `paths` globs**

In the `paths` field of a Claude Code rule, `[` opens a bracket expression such as `[abc]`. If the `[` can't be read that way, as in `photos [2024/**`, the pattern is invalid and matches nothing. The rule's other patterns continue to work. A literal `[` in a file name has to be escaped with a backslash inside single quotes:

```markdown
---
paths:
  - 'photos \[2024/**'
---
```